**Q: In Go I logged a workflow event with an empty `WorkflowRunID`. Did the SDK drop the value?**

**A:** Check the event type first. In Claude Managed Agents (beta), every `workflow_run.*` event carries the ID of its workflow run, formatted `wrun_…`. The single case with no value is a `workflow_run.error` sent when no run was created, and Go represents that as `""`. In JSON the field is `workflow_run_id` and the empty value is `null`. C# shares Go's field name, `WorkflowRunID`, while Java uses `workflowRunId` and PHP uses `workflowRunID`. The missing value appears as `None` in Python and Rust, `nil` in Ruby, and `Optional.empty()` in Java. On any other run event, the ID is set.